**The Docker Compose `setup` component for MCP tunnels**

The `setup` component of a Claude Enterprise MCP tunnel on Docker Compose writes its certificate authority (CA) and the proxy's server certificate to `data/`. If it finds a CA there, it keeps it. When setup needs no token, as with your own CA, run only this command, from the deployment directory on the first host:

```bash
docker compose run --rm -T setup
```